`ListSkills` and `ListAgents` are narrow IAM actions on Claude Platform on AWS: the first maps to `GET /v1/skills` and the second to `GET /v1/agents`, the collection of Claude Managed Agents agents. Despite the `List` verb, neither one authorizes a version listing. `GET /v1/skills/{id}/versions` is authorized by `GetSkill`, and `GET /v1/agents/{id}/versions` is authorized by `GetAgent`. All four names belong to the `aws-external-anthropic` namespace.